Priya builds a booking site for a chain of climbing gyms, and she spends her afternoons approving Claude Code's actions one prompt after another. She would rather settle the question a single time and get back to her own work.

Claude Code's permission modes exist for this. A permission mode is a setting that determines what Claude is allowed to run without stopping to ask. Priya picks one mode that matches the job in front of her and the level of trust she is comfortable with, and Claude then works at that level instead of seeking approval for every action. For the everyday modes (manual, accept edits, plan and auto), she presses shift-tab to cycle to the one she wants. The status bar at the bottom shows which mode is active.